Three situations end with the same phone call or email. An organization wants to start receiving records of Anthropic staff viewing its covered content. Another is unsure whether those records are already switched on. A third runs a platform that serves Claude to its own end users and needs to talk through its case, since platforms cannot get the feature on request. For each of these Access Transparency matters, the person to reach is the organization's Anthropic account representative.